A team making an internal IT helpdesk bot would like its agent's definition to be a small, readable text file and not a hand-written request. With self-hosted Claude Managed Agents, the `ant` CLI can create an agent from Markdown. YAML front matter at the top of the file carries the name, the model and the tools, and the body text follows it.

They save this as `quickstart-agent.md`:

```markdown
---
name: Quickstart agent
model: claude-opus-5-6
tools:
  - type: agent_toolset_20260401
---

You are a helpful assistant.
```

With `ANTHROPIC_BASE_URL` and `ANTHROPIC_API_KEY` pointing at their own server (without them, `ant` calls the hosted service), they run:

```bash
ant apply --yes quickstart-agent.md
```

The command creates an agent named Quickstart agent on `claude-opus-5-6`. Its `agent_toolset_20260401` entry supplies the built-in tools.